**`CLAUDE_CODE_ADDITIONAL_DIRECTORIES_CLAUDE_MD`**

Setting `CLAUDE_CODE_ADDITIONAL_DIRECTORIES_CLAUDE_MD=1` makes Claude Code load CLAUDE.md files, `.claude/rules/` and `CLAUDE.local.md` from directories added with `--add-dir`. Without it, none of those files load from an added directory. `CLAUDE.local.md` has one more condition: the `local` setting source must be active, which it is by default.

```bash
CLAUDE_CODE_ADDITIONAL_DIRECTORIES_CLAUDE_MD=1 claude --add-dir ../shared
```